# A note to a new teammate: why the run report has gaps

You asked why our nightly report shows some workflow runs with no ending. The report covers Claude Managed Agents sessions (beta), where a workflow run is the execution of a multi-agent program that the agent wrote. It fills its table from the live event stream, while a second job archives or deletes old sessions.

We assumed that an open run would block that second job. It only might. Archiving or deleting a session with a run open can return 400, whatever the session's status, and `error.details.error_code` can be `"workflow_run_open"`, but the request can also succeed. The firm refusals with that code are for updating the session's `agent` while any run is open, even paused, and for archiving an open run's thread that the server hasn't already archived.

When an archive succeeds, every open run ends with `{"type": "stopped"}`. The stream stays silent about it: neither `workflow_run.status_ended` nor the `workflow_run.phase_ended` of an unfinished phase is delivered there. When a delete succeeds, no `workflow_run` event reports the ending at all.

For archived sessions the gaps can be repaired. There is no endpoint for listing runs, so list the session's events and derive the state. Follow the pages to the end: send each `next_page` back as `page`, and stop when it is absent or `null`. Our Ruby job reads `next_page_` and compares it with `nil`. The equivalents are `None` in Python and Rust, `Optional.empty()` in Java and `""` in Go, and the field is `nextPage` in Java and PHP and `NextPage` in C# and Go.

For sessions we delete, make the job confirm beforehand that every run has ended.